**Reference card: the five effort levels of Claude Opus 4.8, from cheapest to most expensive**

On the Claude API, the effort parameter sets how Claude Opus 4.8 balances intelligence against token spend. Turning it down gives up capability in return for faster speed and lower cost.

| Level | Where it belongs | What to watch for |
|---|---|---|
| `low` | Short, scoped tasks and latency-sensitive workloads | Reserve it for work that is not intelligence-sensitive. |
| `medium` | Cost-sensitive use cases that must consume fewer tokens | The saving is paid for with some intelligence. |
| `high` | Work that needs a balance of token usage and intelligence | Treat it as the floor for most intelligence-sensitive use cases. |
| `xhigh` (extra high) | Most coding and agentic use cases | It is the best setting for most such work and the place to start. |
| `max` | Intelligence-demanding tasks, as something to test | Gains appear in some use cases, but added tokens might bring diminishing returns, and it can sometimes overthink. |

**Reading the bottom two rows.** Claude Opus 4.8 follows its effort level strictly, and this is most visible at the low end. At `low` and `medium` it scopes its work to the request and does not go beyond it, which benefits latency and cost.

**Reading the top two rows.** The highest level is not automatically the right one. For a coding agent, `xhigh` is the recommended starting point, and `max` is a candidate to try when the task demands a great deal of intelligence.

**Using the card.** Pick a starting row: `xhigh` for coding and agentic work, at least `high` for most intelligence-sensitive work. Then experiment with the other levels to tune token usage and intelligence further.